Yusuf's team runs a remote MCP server written in Go and a crawler written in Python. Before hand-writing code to publish and read pre-connection descriptions, he looks for existing work to study.

SEP-2127 (created 2026-01-21, now Final) lists two experimental SDK implementations of MCP Server Cards, the public metadata documents that describe a remote Model Context Protocol server.

For the Python SDK, pull request python-sdk#2951 offers server-side card construction and serving, client-side fetch and validation, and Pydantic models for the `ServerCard` shape. Its client half matches what the crawler needs.

For the Go SDK, go-sdk#1024 is a server-side reference implementation for constructing and serving cards, which suits the team's server. SEP-2127 describes it as server-side, so fetching and validation are best studied in the Python work. Both are experimental.